Months ago, Hana described one of her recipe service's tools as "Handles meal plans." Since then the tool has changed: it now only returns the plan for one given week. She is preparing her MCP connector, the server that offers these tools to Claude, for Anthropic's directory, and the old wording is still there.

The directory's review criteria ask for narrow, accurate descriptions. Each tool description should state precisely what the tool does and when to invoke it, and it must match the tool's actual behavior. It should also describe the tool instead of telling Claude how to behave.

Hana rewrites hers as "Returns the saved meal plan for one specified week. Use when the user asks what is planned for that week." She then compares every other description with what its tool really does, and removes any sentence that directs Claude's behavior.